To fill in escalation entries that match an organization's structure, Anthropic's regulatory-legal plugin gathers one set of details from in-house users and another from midsize or large firms. In-house, the topics are who the GC/CLO is, what the escalation matrix looks like, and when a matter goes to the business. At a firm of that size, they are billing thresholds, the approval chain, and who signs off above the user. The skill that asks is cold-start-interview, in the claude-for-legal repository.